**Someone told me the Trussi AI plugin has listing tools only for customers and calendar events. True?**

That is mistaken. Those two exist, but the Trussi AI plugin's Claude marketplace listing shows eleven tools for the Trussi roofing CRM that begin with `trussi_list`:

```
trussi_list_calendar_events
trussi_list_company_documents
trussi_list_customers
trussi_list_dead_lead_reasons
trussi_list_job_catalog
trussi_list_locations
trussi_list_production_orders
trussi_list_project_activity
trussi_list_project_comments
trussi_list_project_files
trussi_list_project_supplements
```

Four of them concern projects, covering activity, comments, files and supplements. The others name calendar events, company documents, customers, dead lead reasons, the job catalog, locations and production orders.